Ingrid is reviewing a contractor's code for a bike-rental company's in-chat contact list. She wants to know which label on the page actually makes the chat show a working interface instead of raw markup: the address prefix or the content type.

Anthropic's `build-mcp-app` skill separates the two for widget resources in an MCP app, an MCP server that serves interactive components. The `ui://` URI scheme is a convention. The MIME type is mandatory: it must be `RESOURCE_MIME_TYPE`, whose value is `"text/html;profile=mcp-app"`. That value is how the host knows to render the resource as an interactive iframe rather than just display the markup.

The constant is imported from `@modelcontextprotocol/ext-apps/server`, and Ingrid should look for it in the `contents` that the resource's callback returns, next to the HTML string:

```typescript
contents: [{
  uri: "ui://widgets/contact-picker.html",
  mimeType: RESOURCE_MIME_TYPE,
  text: pickerHtml,
}],
```